**Bundle or settings? I have five Slack channels that need the same Claude tools, plus one channel that only needs a note about tone.**

Use both, one for each job. For the five channels, pick a Claude Tag Bundle, which is a named set of access such as connectors, repositories, and plugins, with optional instructions. Bundles fit when Claude should have the same access in several channels or across a whole workspace. They also fit when you need to update the instructions that go with a set of tools.

The tone note is different: its only purpose is to give instructions to one channel. For a single channel or workspace, change the Claude Tag settings instead. The Claude Tag API, which attaches Bundles, is in beta and open to Claude Enterprise organizations only.